**Q: Can anything alert me if someone weakens our Claude Enterprise settings, like turning off SSO enforcement?**

Yes, Bluebear Security does this. It uses the Claude Compliance API, which lets security platforms monitor Claude activity, to continuously check a Claude Enterprise organization's security settings against a secure baseline. The settings it checks include SSO (single sign-on) enforcement, trusted devices, permission bypass, network egress, data retention, and connector auto-approval. When a control drifts from the baseline, Bluebear opens an incident that includes remediation steps. It also ties Claude activity to what AI coding agents executed on developer machines. Before you follow the Bluebear Security setup guide, your organization's Primary Owner has to enable the Compliance API under Organization settings > API, since no other role can turn it on.